**What's the point of giving a model problems it might fail at? Ramp seems to do this on purpose.**

Ramp CTO Rahul Sengottuvelu sees those failures as a list of what to try next. Talking with Boris Cherny on Office Hours, he argued that really understanding the boundary where models break is very important, because those are the problems Ramp wants its people to attempt when the next Fable or the next model release comes out. He made the point right after describing how he handed the Fable model deep problems in Ramp's monolithic Python codebase, such as fixing all import cycles and making the app lazy.